Kenji, a backend developer at an online retailer, keeps getting a 400 response when he tries to list a workspace on his organization's telemetry destination. Both IDs in his request are correct, and the workspace is not archived.

The cause lies in how the destination is configured. Its `workspaces.type` is `all`, and in the Claude API a destination of that type has no workspace list. The Add a Telemetry Destination Workspace endpoint, `POST /v1/organizations/telemetry_destinations/{destination_id}/workspaces/{workspace_id}`, adds an entry to such a list, so with nothing to add to, the API returns 400.

Retrying the same call will not help. To change which workspaces an `all` destination covers, Kenji needs to update the destination's `workspaces` instead. The add endpoint suits destinations that keep a list, where entries are covered under `include` and left out under `exclude`.